An engineering manager at a software vendor is drafting a roadmap and wonders how long another company took to add a new language model to a product sold to large businesses. One published example is Harvey, the legal AI company. According to Anthropic's case study on Harvey, the company integrated Claude across its enterprise platform in under one month, a pace the case study calls "remarkable speed for an enterprise deployment." It credits both Harvey's technical capabilities and Anthropic's support throughout the process. On early reception, Niko Grupen, Harvey's Head of Applied AI, said: "Initial feedback from beta testers has been quite strong." The manager should read the timeline as one company's result, and the comment as Grupen's report on beta testers at an early stage of the rollout.